Compaction that happens simply because the parameter was sent is available in the Claude API's beta Messages API. No trigger has to be set and no pause flag exists for it. Once the signed `compaction` block summarizing the whole conversation is produced, no further sampling takes place after it. This behavior belongs to the object named `BetaSummarizeCompaction`.